**Keep-tail compaction: definition**

"Keep-tail" names a variant of on-demand compaction on Claude Platform's Messages API. Ordinary on-demand compaction swaps a conversation's history for a summary block. The keep-tail variant summarizes only the older turns, and the application sends the last few turns after that summary with their wording untouched. It suits conversations where the newest exchanges have to survive verbatim while the earlier material can be condensed. The feature is in beta on select models, and requests need the beta header `compact-2026-09-04`.